**I'm on the Free plan. I assume that quick entry pop-up in Claude Desktop is one of those paid-only perks?**

It isn't. Quick entry, the Claude Desktop feature that lets you open Claude from any app with a keyboard shortcut, is available to all Claude users on macOS: Free, Pro, Max, Ultra, Team, and Enterprise plans alike. What limits it is your platform rather than your plan. You need Claude Desktop installed and running on a Mac with macOS 12 or later, or macOS 14 or later if you want voice dictation. Windows users can run Claude Desktop, but currently without the quick entry features.